# How to add a public method to beta Messages in anthropic-sdk-python

These steps follow REVIEW.md, the review instructions in the anthropics/anthropic-sdk-python repository. Skipping one produces a finding that reviewers report as Important.

1. **Assign the method on the platform clients.** A new public method on `Messages` or `AsyncMessages` in `src/anthropic/resources/beta/messages/messages.py` must also be assigned in `src/anthropic/_cloud_clients/bedrock/_beta_messages.py` and in `src/anthropic/_cloud_clients/vertex/_beta_messages.py`. You may leave off an endpoint that the platform does not serve.

2. **Add a sync test if you repeat parameters.** A hand-written method that repeats a generated method's parameters, as `stream` and `parse` repeat `create`, needs an `assert_signatures_in_sync` or `assert_overloads_in_sync` test.

3. **Check the case of each new hand-written public name, parameter and option.** In PascalCase and camelCase, an initialism (an abbreviation made of initial letters) is written in capitals, as in `APIKey` and `UserID`, unless it starts a camelCase name. A product name that isn't an initialism keeps its own capitals, as in `GitLab`. Reviewers let wrong case pass when the name overrides or implements an existing one, or is the same option on another client.

4. **List the additions in the pull request description.** Any new public name, parameter or option that the description omits is reported.

5. **Switch the feature off and look again.** A behavior change that still applies with the pull request's feature switched off is Important.

6. **Read `CLAUDE.md`.** Reviewers report a violation of that file and quote the rule.